**No slowdown on resuming an idle session**

For a product where response time counts and people come back after breaks, price is one factor among others in the choice of cache lifetime. Anthropic's pause tests found that the turn following a break kept the latency of a warm cache, one that already holds the prompt prefix, on both Claude Opus 5 and Claude Sonnet 5. The Claude API setting that gave this result was the 1-hour prompt cache duration.